**Q: I keep tweaking my Claude prompt and honestly can't tell if it's getting better. What should I have set up before I start?**

Three things, according to a reference answer in the evaluation set of the Claude Cookbook "Retrieval augmented generation" guide from July 2024:

1. Clear success criteria.
2. Ways to empirically test against those criteria.
3. A first draft prompt to improve.

Your difficulty points to the first two items. Define what counts as success, then set up tests that measure the prompt's results against that definition. If you already have a prompt that you are editing, it serves as the first draft, so the third item is covered.